A mobile developer is typing a free-form reply into the `Other` answer of a question that Claude asked in Claude Code. His single-letter shortcut just types the letter there, and he wants to know which of his shortcuts remain usable without leaving the box.

While a text field inside a dialog or panel has focus, Claude Code sends plain printable keys to the field, but three kinds of keys still run their bindings. The first kind is keys that type no character, such as Enter, Escape, Tab and the arrow keys. The second is any key pressed with Ctrl, Alt or Cmd. The third is the second keystroke of a chord already in progress, where a chord is a space-separated sequence such as `ctrl+k ctrl+s`.

He should therefore move the shortcut in `~/.claude/keybindings.json` from a bare letter to a combination such as `ctrl+q`.